**Given an artifact version in the Claude Compliance API, how can I tell which conversation it came from and when it was made?**

Look at two fields of the `ArtifactRetrieveResponse` object returned by `GET /v1/compliance/apps/artifacts/{artifact_version_id}`. The `claude_chat_id` field is a string identifying the chat that the artifact belongs to. The `created_at` field is a string in date-time format holding the creation timestamp.

Note the scope of each: `claude_chat_id` ties the artifact to its chat, while `created_at` records when this artifact version was created.